`s3:GetObjectVersion` and `s3:ListBucketVersions` let a customer's users read earlier versions of transcripts and review files in an Enterprise Frontier Safeguards (EFS) bucket. They are additions to a base set in the users' own IAM policies: `s3:GetObject` under `transcripts/` and the review folders, `s3:ListBucket` limited to those folders by an `s3:prefix` condition, and `kms:Decrypt` on the bucket's key. The version permissions take the same limits. Grant nothing in S3 on other folders, because that key encrypts the retained data files as well.